**Same S3 setup for EFS on Claude Platform and on Claude Platform on AWS. If writes fail, is the time before data loss the same for both?**

It isn't. Enterprise Frontier Safeguards (EFS, in beta) retries failed writes of Sealed Safety Data (encrypted prompts, responses, and model reasoning) to an Amazon S3 bucket for a limited time, and Anthropic deletes data that hasn't arrived. The timing depends on the platform:

- **Claude Platform:** deletion happens about 72 hours after the request.
- **Any other platform, including Claude Platform on AWS:** deletion can happen as early as about a day after the request.

Both clocks start at the request, not at the moment you spot the failure. The data isn't sent to Anthropic-managed storage instead, so tell your Anthropic account team as soon as you notice a problem.